The chief of staff at a growing nonprofit has watched new hires take months to learn who approves what and how choices really get made. Before adding an AI assistant to the organization's Slack, he wonders whether it would stay a stranger to all of that or become more familiar over time.

Anthropic addresses this in describing Claude Tag, the product in which teams tag Claude in Slack as @Claude. Its claim is that the longer Claude works with a team, the more it understands three things: how the organization thinks, how decisions get made, and who owns what.

Anthropic also describes memory across threads and days within a channel, where Claude's context can draw on previous conversations and channel-scoped memory.